**The approval page in Linked billing**

The approval page is a page shown to the customers of an app that uses Linked billing, a feature of Claude Platform OAuth. Its audience is the app's customers, so a developer who supports those customers needs to know it. Claude Platform OAuth has the status of a Beta Service: it is prerelease software, it can change during the beta, and it might not be suitable for production use.